A leftover environment variable that had no effect on self-hosted Claude Managed Agents 0.18.0 can matter after a move to 0.20.0. If it holds `otlp`, your OpenTelemetry collector receives the server log, whose lines may identify individuals. If it holds something outside `otlp`, `console`, and `none`, the server fails to start. Operators with no wish to export the server log should unset `OTEL_LOGS_EXPORTER`.